A cloud administrator at a logistics firm is asked how a nightly script should prove its identity when it messages an agent. The script's author had started writing request-signing code by hand, using AWS credentials already exported in the shell.

Curl can do the signing. A call to the beta Send Events endpoint for Managed Agents sessions on Amazon Bedrock (`POST /anthropic/v1/sessions/{session_id}/events`) can authenticate with AWS Signature Version 4 through three arguments:

```bash
--aws-sigv4 "aws:amz:$AWS_REGION:bedrock" \
--user "$AWS_ACCESS_KEY_ID:$AWS_SECRET_ACCESS_KEY" \
-H "x-amz-security-token: $AWS_SESSION_TOKEN"
```

The first names the region and `bedrock`. The second supplies the access key ID and secret access key, joined by a colon. The third passes the session token in the `x-amz-security-token` header. The author adds these lines to a curl command aimed at `https://bedrock.$AWS_REGION.amazonaws.com/anthropic/v1/sessions/$SESSION_ID/events` and drops the home-made signer.